Whether an API key can manage an Anthropic organization depends on its scope. A key scoped to a single workspace gets an answer from `GET /v1/organizations/me` and from no other path under `/v1/organizations/*`. For most of the remaining Admin API endpoints there are two key types that work: the `sk-ant-admin...` Admin API key, and an organization-scoped API key linked to a user or service account. Service accounts, federation issuers and federation rules need an `org:admin` OAuth token regardless.